Platform support for structured outputs, which make Claude's response follow a developer's JSON schema, covers seven entries, and each one has stable status:

- Claude API
- Amazon Bedrock
- Amazon Bedrock (bedrock-runtime)
- Claude Platform on AWS
- Claude Models on Google Cloud (Anthropic managed)
- Claude Models on Google Cloud (Google managed)
- Microsoft Foundry

The feature's overall status is stable as well.